Blue text marks an input, black text marks a formula, and green text marks a link to another sheet. Under this font color scheme, a cell's type in a discounted cash flow (DCF) workbook is shown by its color. The scheme is a required item, written as "Blue=inputs, Black=formulas, Green=sheet links", in the final checklist of the dcf-model skill from Anthropic's anthropics/financial-services GitHub repository.